Four levels at most is the depth that the Zoom plugin's singleton hierarchy guide gives for the object tree of the Zoom Video SDK for Web, one fewer than the 5-level maximum it gives for the Windows SDK. The two trees also start from different roots. On the web, navigation begins at the `VideoClient` returned by `ZoomVideo.createClient()`; on Windows it begins at `IZoomVideoSDK`. The guide belongs to the plugin's video-sdk skill, published in Anthropic's knowledge-work-plugins repository.